To shorten a non-lawyer's meeting with an attorney about potentially blocking patents, it helps to arrive with one page that already sets out the essentials. Such a page describes the product, names the jurisdictions in scope, records the search run and its gaps, lists the patents that surfaced with the first-pass claim-chart read for each, collects the open questions, and supplies three questions to put to the attorney. Claude generates this 1-page brief for non-lawyer users under the instructions of `/ip-legal:fto-triage`, a skill in the ip-legal plugin of Anthropic's claude-for-legal repository.